A user who wants Claude to answer out loud in a back-and-forth spoken conversation, with the ability to use connected tools, is looking for voice mode. A user who only wants to skip typing in Claude for iOS or Android, and is happy to read the answer, needs dictation, which turns speech into a written prompt that receives a text reply.